**A saved Claude Tag credential `id` after a secret is replaced**

An integration that stores a Bundle credential's `id` can keep using that value after it replaces the secret through the Claude Tag API (beta, Claude Enterprise only), because the `id` is unchanged. The Activity Feed logs this as `ccr_agent_proxy_credential_updated`. The outcome differs when a person types the new secret into claude.ai: the credential gets a new `id`, so the stored value is the old one. The event for that case holds the earlier ID in `previous_credential_id` and the new one in `credential_id`, and it is named `ccr_agent_proxy_credential_rotated`.